**Org-wide sharing was planned, local storage came first**

Improved sharing and management across a whole organization, including private plugin marketplaces, was something Anthropic described as arriving in the weeks after its announcement. In the meantime, each package lived locally on the user's own machine. That was the state of things when Anthropic introduced plugins to Cowork, where a plugin groups skills, connectors, slash commands, and sub-agents to tailor Claude to a role, team, and company.